Three colleagues at a design agency have different visual needs. Tom enlarges his display with a magnifier, Ines feels unwell when text shimmers, and Pavel has trouble telling some colors apart. None of them listens to synthesized speech, and they wonder whether Claude Code's screen reader mode is what they should all enable.

It isn't. Screen reader mode is the opt-in mode that swaps the visual interface for plain, linear text, and it is meant for tools such as VoiceOver and NVDA. Claude Code has a separate option for each of these three needs:

- Tom sets the `CLAUDE_CODE_ACCESSIBILITY` environment variable to `1`, which keeps a terminal cursor visible for screen magnifiers.
- Ines sets `prefersReducedMotion` to `true` for reduced or no animations.
- Pavel sets `theme` to `dark-daltonized` or `light-daltonized`, the colorblind-friendly themes.